A value such as `https://keycloak.example.com/realms/tickets` is a Keycloak realm's issuer URL, and it has to be mapped from the identity provider that represents a self-hosted Claude Managed Agents deployment. This is one of the client changes made so that the realm accepts the deployment's workload authorization grants. The place to enter it is the deployment's client, under **Advanced**, as a **Custom audience mapping**.